A default Helm install of a Claude Enterprise MCP tunnel has two tunnel clients, and all installs together should stay at three pods and hosts or fewer, or one can be refused. That leaves room for one more when a certificate option change adds a second install. Where three are already running, make room beforehand by reducing one install's count and applying it. The setting is `gateway.replicaCount`, and next to one default install the second install sets it to `1`:

```yaml
gateway:
  replicaCount: 1
```